**`thinking` blocks and text before a tool call (Claude API)**

On some Claude models, a `thinking` block can hold text that Claude writes ahead of a tool call, in place of the `text` block an application might expect. Calls to the `wait` tool count as tool calls here. At the default `thinking.display` setting on those models, the block comes back empty. With async tool calls, which keep running after their first result, Claude can report on one call and then use `wait` for another, so that report can be hidden from the application.